**Half the hiring cycle, 70% lower cost**

Cutting hiring cycle time by 50% and lowering the total cost to hire by 70% are the average employer outcomes reported in an Anthropic Claude Platform case study. Those averages describe employers that used Skillfully, a recruiting company whose platform relies on Claude to generate job simulations in which candidates demonstrate their skills rather than only listing them on a resume.